# Confluence Body Formats Compared

A Confluence page body can be expressed in several formats. The reference file of the confluence-api skill, part of Anthropic's claude-tag-plugins repository, lists eight. A reader selects one with `?body-format=X` on a GET request, and a writer names one in `body.representation`.

| Format | Access | What it is |
|---|---|---|
| `storage` | read and write | A string of XHTML with `<ac:...>` macros |
| `atlas_doc_format` | read and write | A JSON string containing an ADF document |
| `view` | read | Rendered HTML, macros expanded, relative URLs |
| `export_view` | read | Like `view`, with absolute URLs |
| `anonymous_export_view` | read | The export view as an anonymous user sees it |
| `styled_view` | read | A view with inline styles |
| `editor` | read | An internal editor format |
| `wiki` | write | Legacy wiki markup, deprecated |

Among the five read-only formats, the reference calls `view` best for reading and says to avoid `editor`.

The two writable-and-readable formats differ in handling. A `storage` value is XHTML text. An `atlas_doc_format` value is JSON wrapped inside a string, so it needs a second parse, for example `jq '.body.atlas_doc_format.value | fromjson'`. On write, that value must be a JSON-encoded string and cannot be a nested object.

ADF, the document format behind `atlas_doc_format`, shares its node types with Jira descriptions. These include `doc`, `paragraph`, `heading`, `bulletList`, `codeBlock`, `table` and `panel`. Because the node types match, content can round-trip between Confluence and Jira.